**Q: I clicked Create tunnel in the Claude Console, got a domain, and expected my private MCP server to be reachable. Nothing is connected. What did I miss?**

Creating an MCP tunnel on Claude Platform (research preview) provisions it and assigns a domain like `abcd1234.tunnel.anthropic.com`, but that step establishes no connectivity. Two more conditions must both be met: your tunnel stack, deployed inside your network with Helm or Docker Compose, has to dial in with the tunnel token, and a CA certificate has to be registered on the tunnel.

With programmatic access through Workload Identity Federation, the deployed stack fetches the token and registers the CA certificate for you. In the manual flow, you reveal the token on the tunnel detail page, register a CA certificate yourself, and give the stack the token and server certificate as secrets.